**Asking Claude to evaluate your skill on claude.ai**

To find out whether a custom skill improves Claude's output while working in claude.ai, you ask Claude to evaluate the skill. One check comes before that request: visit the page that lists your skills, claude.ai/customize/skills/yours, and confirm that the evaluation helper is switched on there. That helper is Anthropic's `skill-creator` skill, which runs your skill on agreed test prompts, presents the results, and assists with revisions.